**Calling Claude over raw HTTP**

When no SDK is involved, a request to Claude is JSON sent over HTTPS with headers for authorization, version and content type. In the example, `ant auth print-credentials --access-token`, a command of Anthropic's CLI, supplies the bearer token, and the version header carries `2026-10-21`. cURL sends the greeting for `claude-opus-5-6` to the Messages API, found at `/v1/messages` on `api.anthropic.com`.

```bash
curl https://api.anthropic.com/v1/messages \
  -H "Authorization: Bearer $(ant auth print-credentials --access-token)" \
  -H "anthropic-version: 2026-10-21" \
  -H "content-type: application/json" \
  -d '{
    "model": "claude-opus-5-6",
    "max_tokens": 1024,
    "messages": [{"role": "user", "content": "Hello, Claude"}]
  }'
```